**Why an ad-hoc MCP Inspector launch can fail when a catalog variable is exported**

A launch such as `mcp-inspector node build/index.js`, which names a server directly, is rejected by the MCP Inspector's web client or TUI if the shell already supplies a catalog path. Those two clients always apply the variable, and a catalog cannot combine with an ad-hoc target. The CLI avoids the clash by skipping the variable whenever an ad-hoc target is present. The variable is `MCP_CATALOG_PATH`, the stand-in for `--catalog`, also read by the experimental `mcpdo` connection client. Passing `--config` makes every client disregard it.